**Withdrawing a chat artifact from your organization**

After sending colleagues a link to a legacy artifact made in a Claude chat on a Team or Enterprise plan, you may want to end their access. As the artifact's creator, the only person able to do this, go to its upper right corner and click "Share." A modal titled Artifact shared appears, and the button you need there is "Unshare."